**What do I get back from `rewindFiles()` in the TypeScript Agent SDK?**

The operation produces a `RewindFilesResult`. Only one field is guaranteed: `canRewind`, a boolean. Everything else is optional, so guard for `undefined` before reading it. `error` is a string, `filesChanged` is an array of strings, and `insertions`, `deletions` and `skippedLinks` are numbers.

```typescript
type RewindFilesResult = {
  canRewind: boolean;
  error?: string;
  filesChanged?: string[];
  insertions?: number;
  deletions?: number;
  skippedLinks?: number;
};
```

Code that logs `result.filesChanged.length` without a check can throw, because the type allows that array to be missing. The `skippedLinks` count, which covers tracked paths skipped for link safety, also depends on your version: it requires Claude Code v2.1.216 or later.